Marco maintains a game engine with four colleagues, and he wants two other people to look at every renderer change. He asked for two approvals in Claude Approvals, then saw a pull request pass after a single teammate approved it.

The cause is how `seats` counts. In a rule's `verdict` in the policy file `.claude/approvals.yml`, `seats` says how many accounts the rule requires, and the pull request's author can be one of them. Marco's `seats: 2` was met by the author plus one reviewer. Raising the number leaves room for the author:

```yaml
# under rules
  - purpose: "Renderer changes take three people, the author included."
    paths: ["renderer/**"]
    verdict: { claude: comments, seats: 3 }
```

The field takes a number from `0` to `16`. It also takes a list of up to eight sets, for rules that need to choose which accounts count.